Poor text quality "destroys trust and kills retention" when AI represents a creator to paying customers, in the view of a CEO whose whole product is text: Instagram carousels, DM (direct message) responses and Reels scripts. That reasoning is why his company accepted higher model prices. "Claude models come at a premium, and we chose them anyway," is how ChatPlace CEO Ilia Pankratov put it in Anthropic's case study.